`wait_for_message` is one of two messaging tools in the Claude Cookbook's async multi-agent orchestration recipe, written with the Anthropic Python SDK. It accepts no inputs and blocks the calling agent until another agent sends it a message. An agent should call it only when it has nothing else to do, because messages also arrive automatically, appended to the result of any other tool call.

```python
WAIT_FOR_MESSAGE = {
    "name": "wait_for_message",
    "description": (
        "Block until another agent messages you. Note: messages also arrive automatically appended "
        "to the result of ANY other tool call, so only use this when you have nothing else to do."
    ),
    "input_schema": {"type": "object", "properties": {}},
}
```